**`HTTPS_PROXY`, `HTTP_PROXY` and `NO_PROXY` in Claude Code for Claude for Government**

`HTTPS_PROXY` and `HTTP_PROXY` hold the address of a web proxy that the administrator manages, and `NO_PROXY` holds the bypass list, which must keep `localhost`, `127.0.0.1`, and `::1`. For Claude Code connected to Claude for Government (early access), an administrator adds them to the `env` block of the managed settings, the administrator-deployed configuration on each device. Each variable appears under both its uppercase and lowercase name, next to the required `env` variables. Claude Code then uses that proxy wherever the device connects from, replacing any other proxy setting on the device.

```json
"env": {
  "HTTPS_PROXY": "http://proxy.example.corp:8080",
  "https_proxy": "http://proxy.example.corp:8080",
  "HTTP_PROXY": "http://proxy.example.corp:8080",
  "http_proxy": "http://proxy.example.corp:8080",
  "NO_PROXY": "<your bypass list>",
  "no_proxy": "<your bypass list>"
}
```